**Q: I'm about to give an agent a multi-hour refactoring job in self-hosted Claude Managed Agents. Anything I should put in its instructions?**

Prepare for the 1-hour limit. On Kubernetes and Docker Compose, a sandbox stops after about 1 hour, even mid-turn, and the turn continues in a new sandbox with only some of the work carried over. Two habits help.

First, have the agent upload or push its work as it goes. For a refactor, you could tell it to run `git push` after each finished step.

Second, avoid commands that cause harm if they run twice. A tool call interrupted by the limit runs again from the start, unless your client approved it, in which case it returns an error.